**Questions and answers about zeros in an eval of a Claude application**

*Why can't every unsuccessful attempt simply score 0?*
Scoring that way produces conflation, the main way that harness code (the code around the model call) goes wrong. An infra error, a truncated response, a broken tool or a retry delay ends up in the same column as a real model result, and the model is charged with something the plumbing caused.

*Which events need their own handling in the runner?*
There are six to trace through the code: a timeout, an API or rate-limit error that outlasts the retries, output that cannot be parsed, a response cut off at `max_tokens`, a tool that threw, and a failure in the grader itself. Quietly scoring any of them as 0 contaminates the headline number. Quietly scoring them as a pass contaminates it too.

*Is a refusal one of those errors?*
No. A refusal is a graded outcome. It gets a metric of its own, which keeps zeros from refusals apart from zeros caused by a lack of capability.

*What about a `schema_enforcement_failed` stop?*
When the application does not recover from it, the eval treats it the way it treats a refusal: as a graded outcome with its own metric. The partial output left behind never earns a pass.

*Can a failure raise the score?*
It can in detection, classification and retrieval evals, where "none" is a valid answer. If an empty, crashed, truncated or unparseable response receives the same label as a stated negative such as "no vulnerabilities found", a runner that errors on every input ties with one that looked carefully and found nothing. The grader has to keep the two apart.